**A run ended and the log gives no cause (Managed Agents, Rust)**

An operator reviewing a Claude Managed Agents (beta) run may see that the Rust loop exited without any hint that the session was cut short, for instance by a refusal. That happens when the idle handler looks only at `idle.stop_reason.kind()` and breaks. The cause of an early stop sits in a different, optional field of the same `SessionStatusIdle` event. Read it first with `if let Some(details) = &idle.stop_details`, print `details.kind()`, and apply the exit test on `stop_reason` afterwards.